Whether a follow-up request to the Claude API must include Claude's earlier reasoning turns on what the request delivers. Tool results oblige it to carry all thinking blocks from the turn still in progress. A new user question in a later turn doesn't, though including the blocks is recommended, since the API retains or removes them according to the model and charges only for those it retains. In both situations the method is identical: copy the whole `content` of the response, with no edits, into a single assistant message in `messages`.